Rafael uses Claude Code in his terminal, in his editor and in a scripted nightly job. He assumes multi-agent orchestration exists only in the interactive terminal, and he has started a list of separate off switches to hunt down for each tool.

He can drop both ideas. Dynamic workflows, the scripts Claude writes to orchestrate many subagents, are available in the CLI, the Desktop app, the IDE extensions, non-interactive mode with `claude -p`, and the Agent SDK. His nightly `claude -p` job is therefore covered too. The same disable settings apply on every one of these surfaces, so there is no per-surface switch to learn. For example, `"disableWorkflows": true` in `~/.claude/settings.json` or the environment variable `CLAUDE_CODE_DISABLE_WORKFLOWS=1` is the way to turn workflows off, whichever surface he is using.